**Q: Our IT team runs Claude for Outlook through Amazon Bedrock. Can we standardize on an older Claude model there?**

Not in Outlook. When Claude for Outlook connects through a third-party platform, meaning Amazon Bedrock, Vertex AI, Microsoft Foundry, or an LLM gateway, the supported models are Claude Opus 4.7 and later and Claude Sonnet 5 and later. Model generations before those can't be used in Outlook on any of those platforms.

A direct connection works differently. People who sign in with a Claude account and connect straight to Anthropic pick from the add-in's model menu, and what appears in that menu is determined by their plan and by their organization's settings.